**Preparing an environment for the reference agent**

Python 3.10 or newer is the first thing to have in place, along with two Python libraries, `anthropic` and `mcp`, each at version 2.0 or later. A Claude API key is needed too, and it has to be exposed through an environment variable named `ANTHROPIC_API_KEY`. With these four items, an environment meets the stated requirements of the `agents` project in the GitHub repository anthropics/claude-quickstarts.